Before building a flooring materials estimator, a contractor-turned-programmer wants a tiny Java test: send Claude a multiplication, let it reason if it needs to, and print both the reasoning and the result.

Two Claude API settings cover this. Adaptive thinking lets Claude decide when and how much to think. Summarized display opts in to visible thinking text, which on Claude Opus 5.6 is empty by default. All three classes involved come from `com.anthropic.models.messages`:

```java
import com.anthropic.models.messages.ContentBlock;
import com.anthropic.models.messages.MessageCreateParams;
import com.anthropic.models.messages.ThinkingConfigAdaptive;

MessageCreateParams params = MessageCreateParams.builder()
    .model("claude-opus-5-6")
    .maxTokens(16000L)
    .thinking(ThinkingConfigAdaptive.builder().display(ThinkingConfigAdaptive.Display.SUMMARIZED).build())
    .addUserMessage("What is 27 * 453?")
    .build();

for (ContentBlock block : client.messages().create(params).content()) {
    block.thinking().ifPresent(t -> System.out.println("[thinking] " + t.thinking()));
    block.text().ifPresent(t -> System.out.println(t.text()));
}
```

Here `client` is an `AnthropicClient`, which the Java SDK can build with `AnthropicOkHttpClient.fromEnv()`. The loop labels thinking blocks and prints text blocks as they are.